**`doc-reader` in the KYC Screener template**

`doc-reader` is one of three isolation tiers in the KYC Screener managed-agent template from Anthropic's `anthropics/financial-services` repository. It is the tier that touches onboarding documents, which the template treats as untrusted. Its tools are `Read` and `Grep` only, and it has no connectors. What it returns is JSON that is length-capped and schema-validated.